Customer records in the freeform breakout of Anthropic's Agent SDK workshop are recognizable by IDs that begin with `C-`. Besides the ID, a record lists the customer's email, name, plan, status and notes:

```json
[{"id": "C-...", "email": "...", "name": "...", "plan": "...", "status": "...", "notes": "..."}]
```

This array goes into `customers.json` in `02-breakouts/freeform/data`. Together with a second file, `tickets.json`, it feeds the tool category named `support`.